**The `asked` dictionary**

`asked` is a dictionary in the Python reference client for Claude Managed Agents async tools. It maps event IDs to custom tool calls whose `evaluated_permission` is `ask`. A call stays there until the server echoes the `user.tool_confirmation` event among the session's events. The handler then removes it and starts the tool under two conditions: the echoed `result` is `"allow"`, and the call's ID is absent from `closed`, the set of calls that already have a result. `run` is the client's function that executes the tool.

```python
if event.type == "user.tool_confirmation":
    call = asked.pop(event.tool_use_id, None)
    if call and event.result == "allow" and call.id not in closed:
        threading.Thread(target=run, args=(call,)).start()
```